The scope of Enterprise Frontier Safeguards (EFS, in beta) on Claude Models on Google Cloud (Anthropic managed) is the whole workspace. Once it's on, EFS applies to every request to every model in that workspace. An organization that wants EFS for only part of its traffic uses separate workspaces. One workspace is excluded altogether: the Default Workspace can't use EFS.